Smarter Testing is CircleCI's name for predictive test selection, a feature that runs only the tests that are new or impacted. According to the CircleCI case study, average test run time fell by 75% for customers using the feature. The case study also reports that it cut time-to-feedback by an average of 75% and by up to 97%.